Cogent, the cybersecurity startup, uses Claude in building its own product as well as inside it. The team developed an AI-driven software development lifecycle that integrates Claude into engineering workflows from specification through implementation and review. According to the Cogent case study on claude.com, smaller teams can now move faster while maintaining the high security standards that the company's enterprise customers require.